Minutes before a pairing session, a developer runs `claude update` and receives a message about failed verification. She fears a half-installed or broken tool and considers uninstalling everything.

The message follows this pattern:

```text
Release verification failed for Claude Code <version> (<reason>). The update was not installed.
```

Both `claude update` and `claude install` can print it. It says that Claude Code was unable to confirm the new release as genuine, and it therefore stopped without installing anything. Whatever version was already on her machine continues to work, so she can start the session with it.

Uninstalling is unnecessary. Her next move depends on the `<reason>` value: a value beginning with `sidecar_fetch_` calls for rerunning the command, and any other value calls for trying again later.